**Q: So I've marked one rule wrong and sent another to discussion. Does that actually change what the code-modernization plugin does next, or is it only a record?**

A: Both verdicts have effects in the code-modernization plugin for Claude Code. A business rule marked wrong in review is not used as a test oracle, meaning tests do not treat it as the expected behavior. A rule under discussion stops the build commands until it is settled, provided it is a high-priority rule. The live progress pane lists both kinds under **Attention**, its block for what needs attention. Later x-ray notes, the analysis context attached when Claude reads a legacy file, mention them as well.